Prompt caching in the Claude Messages API does not require choosing a block and marking it by hand. The API can position the cache marker itself, and the spot it selects is the last cacheable block of the request. A developer gets this automatic placement by writing `"cache_control"` at the top level of the JSON request body instead of inside an individual content block.